**Q: Doesn't the plugin-dev `test-command-performance.sh` script time my Claude Code slash command automatically?**

It does not. The response-time script in the plugin-dev command-development testing guide (anthropics/claude-plugins-official) takes the command name as its argument, loops over five runs, and records each start time with `date +%s%N`. Invoking the slash command and recording the end time are manual steps. The loop looks like this:

```bash
COMMAND="$1"

for i in {1..5}; do
  echo "Run $i:"
  START=$(date +%s%N)

  # Invoke command (manual step - record time)
  echo "  Invoke: /$COMMAND"
  echo "  Start time: $START"
  echo "  (Record end time manually)"
  echo
done
```

After the loop, the script prints what to analyse: average response time and variance. The acceptable threshold it states is under 3 seconds for fast commands.